So that a below-proficiency worksheet does not mark which tasks come with help and which do not, the help is built into the page itself. An organizer, an annotation frame or a sentence support sits within the layout of the task, and no heading, label or side remark sets the supported tasks apart from the rest. Claude works under this constraint when it produces below-tier student pages with `k12-lesson-differentiation`, one of the agent skills in Anthropic's `anthropics/k12-teacher-skills` GitHub repository.